**`configs`: withholding a computer use member**

`configs` holds per-member settings on the `computer_toolset_20260801` entry, the computer use toolset on the Claude API. Every member tool, `zoom` included, is enabled by default. If your environment can't produce zoom images, withhold that member rather than leaving it enabled and returning errors:

```json
{
  "type": "computer_toolset_20260801",
  "configs": { "zoom": { "enabled": false } }
}
```

Should Claude call a member that you withheld or don't implement, return a `tool_result` with `is_error: true` for that block.